**Q: I have `claudeProcessWrapper` set, and past conversations aren't showing up in VS Code. Right folder, filters off. What am I missing?**

Check your extension version. If you use the `claudeProcessWrapper` setting, update the Claude Code VS Code extension to version 2.1.304 or later to see the missing conversations. After updating, look again in Session history (the button at the top of the chat panel) or in the sessions list (the Claude icon in the Activity Bar).

If a conversation is still absent after the update, expand **Archived sessions** at the bottom of either list, where sessions move by default after 14 days without activity. Older conversations may be gone, since Claude Code deletes sessions after 30 days by default, including archived ones.